**Is there a single switch that kills Remote Control in Claude Code for a whole fleet of laptops?**

Yes, the `disableRemoteControl` setting does that. It is a Boolean that defaults to `false`. Once it is `true`, Claude Code refuses the `claude remote-control` command, the `--remote-control` flag, auto-start, and the in-session toggle.

```json
{
  "disableRemoteControl": true
}
```

The key is valid in user, project, local, and managed settings files. For a fleet, put it in managed settings, the ones your organization deploys, which gives you per-device MDM enforcement. Watch one gap: if only employees' computers receive it, Desktop SSH sessions can still connect to Remote Control, since Claude Code there reads the remote machine's settings.